**The `-i` argument of the ping-blocking rules depends on the node**

`-i veth+` names the interfaces in the `iptables` and `ip6tables` rules that block pings from self-hosted Claude Managed Agents sandboxes on Kubernetes:

```bash
iptables -w -t mangle -I PREROUTING 1 -i veth+ -p icmp --icmp-type echo-request -j DROP
ip6tables -w -t mangle -I PREROUTING 1 -i veth+ -p ipv6-icmp --icmpv6-type echo-request -j DROP
```

Run `ip link` on the node and replace `veth` with the prefix of the pods' interfaces. There is one exception. When those interfaces have a `master`, for example `cni0` on k3s, write that name in place of all of `veth+`.